**`time_bucket_width` and `actor_ids[]`: new names for two Claude Enterprise parameters**

`time_bucket_width` and `actor_ids[]` are parameters of the beta Usage and Cost Analytics API. The first divides results into time buckets and replaces `bucket_width` from the legacy Claude Enterprise reports, taking the same values. The second filters by identity and replaces `user_ids[]`, taking the same tagged `user_...` IDs. One behavior differs beyond the rename. `usage_report` and `cost_report` fall back to `1d` when `bucket_width` is absent, while `time_bucket_width` is optional, so a request that wants daily rows must state `time_bucket_width=1d`.